**Runbook: rotating a service account that started Claude Managed Agents work on Google Cloud**

This runbook is for teams on Claude Models on Google Cloud (Anthropic managed), the Claude API that Anthropic runs and that you reach through a Google Cloud project. Use it whenever you rotate a service account or remove a user.

Rotation alone stops nothing that is already under way. Claude Managed Agents checks access at the moment a session or a deployment is created and doesn't check again while it runs. A session started under the old service account continues after that account loses its Google Cloud access, and so does a scheduled deployment (beta).

1. **Take inventory.** Review the sessions and scheduled deployments that the outgoing identity created, and decide which ones should end.
2. **Interrupt each session that should stop.** Send the session a `user.interrupt` event. Don't follow it with a `user.message` event.
3. **Wait for `idle`.** Move on only when the session's status is `idle`.
4. **Clean up.** Archive or delete the session if you no longer need it.
5. **Deal with deployments separately.** A scheduled deployment doesn't re-check its creator's access on each scheduled run, so it stays on schedule until someone acts on it. Pause it, update it or archive it.

The two kinds of resource have different stop procedures:

| Resource | After access is revoked | How to stop it |
|---|---|---|
| Running session | Keeps running | `user.interrupt`, wait for `idle`, then archive or delete if unneeded |
| Scheduled deployment (beta) | Keeps running on schedule | Pause, update or archive |